**Code review question: my Compliance API poller saves a cursor after catching up on the Activity Feed. Which value should that be?**

Save `first_id` from the final response of the walk. The poller moves forward through pages with `before_id` and keeps going while `has_more` is `true`. The response where `has_more` is `false` marks the present, and its `first_id` becomes the new cursor for the next run. Ordering explains why the first ID is the useful one: the Activity Feed returns activities newest first. When two activities share the same `created_at`, activity ID breaks the tie.